The owner of a specialty bicycle shop wants an assistant that understands her frame sizes, part names and repair policies. She assumes that someone must train a custom model on her catalog first.

Prompt engineering, which means shaping what is written in the prompt sent to Claude, offers another route. The evaluation set of the Claude Cookbook guide "Retrieval augmented generation" (July 2, 2024, written for Claude 3-era models) names this as a key advantage of prompt engineering: a model can be adapted by providing domain-specific context in prompts, without retraining. For the shop, that means placing the relevant sizing chart or policy text in the prompt alongside the customer's question. The guide's own technique, retrieval augmented generation (RAG), serves a related need by letting Claude draw on internal knowledge bases or customer support documents to answer domain-specific questions.